For a year-over-year chart, a data analyst named Wei wants to pull each employee's Claude cost starting from mid-2025. Her script also writes dates as plain `2026-02-01`, with no time or time zone.

Neither choice fits the legacy `GET /v1/organizations/analytics/user_cost_report` endpoint, which serves Claude Enterprise organizations through an API key with the `read:analytics` scope. Its `starting_at` query parameter is required and marks the inclusive start of the range. The value must be a timezone-aware RFC 3339 timestamp:

```
GET /v1/organizations/analytics/user_cost_report?starting_at=2026-02-01T00:00:00Z
```

Two limits control how far back Wei can reach. First, `starting_at` can be no earlier than 2026-01-01T00:00:00Z, which rules out 2025 entirely. Second, on the first page of results it must fall on a UTC day no more than 456 days before the current UTC day, so the oldest reachable day moves forward over time.